Cascading 401 errors, downstream timeouts and production integrations that break with no warning each have a typical cause, according to Anthropic. The 401 errors come from authentication tokens expiring in the middle of critical workflows. The timeouts follow from rate limits that throttle requests silently. The sudden breakage comes from a third-party API changing its schema. These three failures are named at the start of "How to integrate APIs seamlessly," Anthropic's article of October 27, 2025.